**Design note: owner references and leftovers after the Agent Sandbox `v1beta1` move**

In self-hosted Claude Managed Agents on GKE, volumes, Secrets, pods, and Services can carry an owner reference, a field that points at the object that owns them. References written before the move to `v1beta1` still name `agents.x-k8s.io/v1alpha1`. One loop per environment namespace rewrites them, so that deleted sandboxes don't leave volumes and Secrets behind:

```bash
for object in $(kubectl -n cma get pvc,secrets,pods,services -o jsonpath='{range .items[?(@.metadata.ownerReferences[0].apiVersion=="agents.x-k8s.io/v1alpha1")]}{.kind}/{.metadata.name} {end}'); do
  kubectl -n cma patch "$object" --type=json -p '[{"op":"replace","path":"/metadata/ownerReferences/0/apiVersion","value":"agents.x-k8s.io/v1beta1"}]'
done
```

**Blocked Secret edits.** An admission policy may reject the patches on Secrets. Drop `secrets,` from the `get` list and accept a recurring duty: each time a pre-move sandbox is deleted, remove the Secrets with names beginning `<sandbox-name>-nonce`. Skipping this leaves that session unable to obtain another sandbox.

**Volumes stranded by a reinstall.** When the sandbox chart had to be reinstalled, the loop runs afterward. Any sandbox deleted before then leaves its volume. Put `kubectl -n cma get pvc` beside `kubectl -n cma get sandboxes`, and remove a `workspace-<sandbox-name>` volume only if its sandbox is missing from the list. The files on a deleted volume are gone permanently.

**Closing the migration.** If a Managed Agents upgrade is half done, finish starting the new release first, and run its `helm upgrade` on sandbox charts that were not switched or reinstalled. Then test a command in a new session and in an older one, reading `kubectl -n cma logs deployment/cma-dispatcher` on failure. A maintenance exclusion stays until both tests pass and neither version check reports `v1alpha1`.